**The Data retention page and CMEK in the Claude Console**

The Data retention page of the Claude Console hosts **Encryption keys**, the area where Claude Platform administrators manage customer-managed encryption keys (CMEK), such as a key held in Azure Key Vault. Its direct address is `https://platform.claude.com/data-controls/retention#encryption-keys`. Should **Encryption keys** be absent when the page loads, open the dropdown menu at the top and select **Organization**.